**Asking an MCP server what it supports**

*I'm fairly new to this. Before my client starts sending real work to a Model Context Protocol server, is there a way to ask which versions it handles, and maybe what it can do?*

Call `server/discover`. In Model Context Protocol (MCP) version `2026-07-28`, it is a mandatory RPC (remote procedure call) that returns three things in a single request: the protocol versions the server supports, the server's capabilities, and its identity. With the list of supported versions in hand, your client can select a version up front and declare it in the `io.modelcontextprotocol/protocolVersion` key of each request's `_meta` field. Although the RPC is mandatory, calling it is optional for the client, which is free to send any request directly.